Engineers at a shipping company often work multi-day stretches and complain that one day is too short a grace period before Claude Desktop insists on restarting after a settings change. Their administrator has been delaying updates to avoid the complaints.

The grace period is adjustable in the Enterprise Admin Console, where Anthropic hosts the company's Claude Desktop 3P configuration. On the **Telemetry & updates** page, **Configuration relaunch window** replaces the 24 hours that users normally have to relaunch after a change that needs one. It accepts a value from 0 to 336 hours, so 72 would give the engineers three days.

The setting works in the other direction too. With 0, the app requires the restart as soon as it sees the change, which a running app checks for about every 10 minutes by default.